**First time doing Zoom User OAuth here. After the user clicks Authorize, I assumed Zoom hands me the granted permissions as a ready-made array. Is that right?**

Not quite. According to the OAuth scopes-architecture guide in the partner-built Zoom plugin (in Anthropic's knowledge-work-plugins repository), the granted scopes in User OAuth are returned during the token exchange, in the `scope` field. That field holds a string, and you get an array by splitting it on spaces:

```javascript
const { access_token, scope } = tokenResponse.data;
console.log('Granted scopes:', scope.split(' ')); // ['meeting:read', 'user:read', ...]
```

Each item is one Zoom scope, meaning one permission the user granted. `meeting:read`, for instance, lets the app view the user's own meetings, and `user:read` lets it view their profile.